**The `.env` file of the Zoom plugin's webhook server**

The `.env` file holds the configuration of the Express.js webhook server example in the partner-built Zoom plugin. It defines three variables: the webhook secret token, the port and the Node environment.

```bash
# .env
ZOOM_WEBHOOK_SECRET=your_webhook_secret_token_here
PORT=3000
NODE_ENV=production
```

The server loads these values with `require('dotenv').config()`. `ZOOM_WEBHOOK_SECRET` is mandatory: if it is missing, the server throws an error at startup.